`distinct_connectors_used_count` in user activity, along with `distinct_user_count` and `unclassified_call_count` in connector usage, can be low on any date for certain organizations using the Claude Enterprise Analytics API. This affects organizations that use customer-managed encryption keys, and it also applies under some other data-handling restrictions. To find out whether your organization falls under one of them, ask your Anthropic account team.